**Decide per call, not per response**

Whether to start background work or to answer immediately is a choice that an application makes for each tool call separately. A single Claude Messages API response might hold a call to `run_tests`, a slow tool that the application handles as async by running it in the background, beside a call to `list_packages`, which it answers at once. Treating the whole response as async, or as not async, would mishandle one of them. On models that support async tools, this mix is a case of parallel tool use, where Claude calls several tools together.